**Q: We wrote the prompts ourselves and only our team uses the agent. Can't we just trust the shell commands Claude sends through the bash tool?**

No. Treat every command as untrusted input. The bash tool on the Claude API is a client tool, meaning Claude replies with a `tool_use` block naming a command and your application is what executes it. Your application runs whatever Claude requests, and the safety checks are its job.

In practice, handling commands as untrusted means running the session in an isolated environment, such as a container or a virtual machine, as the least-privileged user able to do the work. On top of that, validate commands against an allowlist, limit the shell's resources, log what ran, and redact secrets from output before it returns to Claude.